A developer maintains one analytics importer for two client organizations. It crashes on a missing key for the first client and works for the second, whose members run Cowork's features inside claude.ai chat. That setup is called Chat and Cowork unified, and the Claude API's Get Connector Usage endpoint (`GET /v1/organizations/analytics/connectors`) reports it in a field of its own. The endpoint requires a Claude Enterprise plan and an API key with the `read:analytics` scope.

The optional `chat_cowork_unified_metrics` field holds connector use recorded while members had Chat and Cowork unified turned on. It is split into chat conversations (`chat.distinct_conversation_connector_used_count`) and Cowork sessions (`sessions.distinct_session_connector_used_count`). Where Chat and Cowork unified is not available, the field is omitted from the response, which explains the crash. The importer must tolerate the absent key, a null field, and a null count in date-range mode where the count cannot be computed.